A maintainer of a booking website sees that automated browser testing has run on a contributor's pull request. He needs to know what went wrong, how to make it happen again, and which part of the code is probably responsible.

The `bugs` component of the Qlane plugin for Claude handles this. Qlane is described in its Claude marketplace listing as AI QA that runs an app in a browser on every pull request. According to that listing, `bugs` shows what Qlane found on a pull request or on a recent test run: defects, failing cases, blocked cases, the steps to reproduce them, and their evidence. After presenting those findings, it locates the likely cause in the repository. The maintainer gets both the reproduction steps and a probable place in the code to start looking.